Priya runs a three-person sales team at a company that sells warehouse software to other businesses. She already does much of her writing in Claude and wonders whether finding prospects and contacting them could happen there too, instead of in yet another browser tab.

One listing in the Claude marketplace on claude.com is aimed at that question. It is a plugin called Seamless, with the tagline "Find leads and automate outreach." According to the listing, Seamless.ai connects three things for B2B (business-to-business) companies: prospecting, outreach and campaign management. The listing's own pitch reads, "Your entire sales pipeline, running inside Claude."

Priya's firm sells to other companies, so it fits the audience that the listing names. To try it, she would go to https://claude.com/marketplace/plugins/seamless and use the "Add to Claude" link, which opens in a new tab.